A trip-planning agent is given a tool for looking up train times. In testing it often goes quiet before producing an itinerary, because the developer's loop treats every response as the final answer and exits.

Two values of the `stop_reason` field in a Claude API response signal that work remains. When it is `tool_use`, Claude wants to call a tool: the application should execute that tool and continue the conversation. When it is `pause_turn`, the model has paused and can be resumed, which happens in agentic flows, where the model works through several steps.

The trip planner's loop should therefore read `response.stop_reason` in the Python SDK after each call. It runs the train lookup and continues on `tool_use`, resumes on `pause_turn`, and takes `end_turn` as the sign that Claude finished naturally.